Limits on a Claude task can count seconds, calls or tokens, and the unit should match the problem. A limit on seconds, such as a task timeout, fits when a user is waiting. A limit on calls, such as a cap on calls per task, fits when loops are the risk. A limit on tokens, such as `max_tokens` or a task budget, fits when replies run long.